Why does a program that has just submitted many PDFs to Claude in one call still have work to do? The requests were accepted for processing that takes place asynchronously, so the answers are collected in a later step. The program has to check how far processing has come and fetch the results when it ends. This is how the Message Batches API handles PDF batches, and an application built on it needs logic for both the progress check and the retrieval.